**Which Claude plans offer plugins inside chat**

Four Claude plans are named as having generally available plugin support in chat: Pro, Max, Team, and Enterprise. To check whether installing and using a plugin in a Claude conversation is generally available to an account, compare the account's plan against that list. The feature the list applies to is the one Anthropic's changelog calls plugins in chat.